`OSError: [Errno -9999] Unanticipated host error` is listed in the ElevenLabs <> Claude cookbook (anthropics/claude-cookbooks) as a symptom of a microphone permissions problem in its voice assistant, alongside a microphone that is simply not accessible. On macOS, the cookbook says to open System Preferences → Security & Privacy → Privacy → Microphone and enable Terminal, or the Python IDE in use. On Windows, the path is Settings → Privacy → Microphone, where microphone access is enabled for Python/Terminal.